**Our bootstrap job is plain bash and curl, and the token exchange works. How does it finish taking over Claude federation config?**

It starts calling the Admin API. The final step in bootstrapping a workload to manage Workload Identity Federation (WIF) is for that workload to create and manage federation issuers and workspace-scoped federation rules itself. A curl job keeps the minted, short-lived `org:admin` token in `ANTHROPIC_AUTH_TOKEN` and sends it in the `authorization: Bearer` header, alongside the API version header, to endpoints under `https://api.anthropic.com/v1/organizations/`.

A workload built on an Anthropic SDK or the `ant` CLI uses its configured federated client instead, which performs the exchange on its own. The `org:admin` rule is the exception to automation, because it must be created in the Claude Console.